**Before and after: closing the gaps in a documentation coordinator (Claude Managed Agents, beta, Python SDK)**

A coordinator on `claude-opus-5-6` delegates to two stored agents: `scanner`, picked because it is cheaper, and `link_checker`, picked for its narrow tool set. The first draft of the `multiagent` argument was:

```python
multiagent={
    "type": "multiagent_20261001",
    "subagents": {"type": "enabled",
                  "predefined_agents": [scanner.id, link_checker.id]},
}
```

This roster lists the workers without restricting the coordinator to them. Inline agents, which the coordinator defines on its own and which run on its model with all its tools, remain allowed by default. Dynamic workflows are also on, with no workers listed for them. The revision:

```python
orchestrator = client.beta.agents.create(
    name="Docs lead",
    model="claude-opus-5-6",
    system="Give page reading to the scanner and URL checks to the link checker. For an audit of hundreds of pages, start a workflow run.",
    tools=[{"type": "agent_toolset_20260401",
            "default_config": {"permission_policy": {"type": "auto"}},
            "configs": [{"name": n, "enabled": False} for n in ("web_fetch", "web_search")]}],
    multiagent={
        "type": "multiagent_20261001",
        "subagents": {
            "type": "enabled",
            "predefined_agents": [
                scanner.id,
                {"type": "agent", "id": link_checker.id, "version": 4},
                {"type": "self"},
            ],
            "inline_agents": {"type": "disabled"},
        },
        "workflows": {"type": "enabled", "predefined_agents": [scanner.id],
                      "inline_agents": {"type": "disabled"}},
    },
)
```

`inline_agents` is now disabled in two places. Under `subagents` it holds direct delegation to the listed agents. Under `workflows` it does the same for workflow runs, and `workflows.predefined_agents` names the scanner as their worker. A roster meant to pin cheaper or narrower workers needs both whenever workflows are on.

The link checker changed to an agent reference fixed at version 4, and `self` was added so the coordinator can spawn copies of itself. The `system` prompt states who receives which task and what triggers a run. On Amazon Bedrock this block is not accepted, because only the `coordinator` type is supported there.